A corporate secretary is assembling a board report and plans to copy several regulation citations straight from the legal team's tracker of policy shortfalls. He asks whether they can be trusted as written.

The status report of the gap-surfacer skill, in the regulatory-legal plugin of Anthropic's claude-for-legal repository, says to verify them first. Its closing warning explains that the tracker's citations were AI-generated upstream, by the reg-feed-watcher and policy-diff skills, and have not been checked against a primary source. It adds that AI-generated regulatory citations "are sometimes fabricated, misquoted, or stale."

The check is called for before closing a gap, before risk-accepting one (a documented decision not to fix it), and before citing one in an attestation, board report or regulator response. The underlying rule should be confirmed against Westlaw, the firm's research platform or the issuing authority's website. His board report is one of the named cases.